When a skill in Anthropic's Small Business plugin finds no opportunity feed, CRM or ledger connected, it has three permitted routes. It can research the web if a public source exists, work from an upload, or ask the business owner. Searching a document store such as Google Drive for something similar is not one of them. This is rule 3 in the plugin's shared `tenant-scope.md`, which forbids a document store from standing in for a missing data connector.